The periodic evaluation run at a concert ticketing company comes back red. A newly promoted set of seat-exchange procedures for its Claude agent is failing in production, and the on-call developer is tempted to patch it live while fans wait for answers.

The procedures are an Agent Skill, a directory containing `SKILL.md` and any bundled files. For Agent Skills on Claude Platform, the recommended rollback plan has two parts. The team maintains the previous version as a fallback whenever it promotes a new one. If the new version then fails evaluations in production, the team reverts to the last known-good version immediately.

Because production requests pin a specific `version`, the on-call developer sets it back to the known-good one. Repairs to the failed version come afterward, and the repaired version should pass the full evaluation suite before it is promoted again.